**The `agent.thinking` event**

`agent.thinking` is a Claude Managed Agents session event that the assistant-ui quickstart README (in anthropics/claude-quickstarts) describes as a progress signal with no reasoning text in the current API. The app therefore renders it as an empty reasoning part. assistant-ui's chain-of-thought group then shows "thinking" activity without the app inventing content. The README adds a warning for developers: "Don't promise streamed reasoning text; the API doesn't send it."